Omar joined a hospital group's recruiting team this week. He has added the Claude plugin for the team's hiring system, but he can't tell whether it is connected properly, whether it knows who he is, or what to request from the administrator if something is missing.

The Greenhouse plugin's `configure` skill is the setup step. It checks the connection and matches Omar's Greenhouse user. It lists his open reqs, the job requisitions he is working on. It then shows which of the plugin's skills his MCP access unlocks, and which scopes a Site Admin must add. That last part gives Omar a specific request to bring to the Site Admin, since adding those scopes is the Site Admin's job.